A music theory tutor on `claude-fable-5-1` needs a dashboard tile showing whether the reasoning it sends back to the Claude API was actually used. The developer had planned to infer this from reply quality.

The API reports it directly. With the beta header `thinking-binding-controls-2026-08-01`, a response from a model that supports thinking includes an `input_transformations` array beside `usage`. Each entry describes one thinking block through `type`, `path`, and `reason`:

```json
{
  "input_transformations": [
    {
      "type": "thinking_dropped",
      "path": "messages.1.content.0",
      "reason": "prefix_binding_mismatch"
    }
  ]
}
```

An empty array means nothing was dropped and nothing invalid was let through. The dashboard code should skip any entry whose `type` or `reason` it doesn't recognize. One gap remains in this preserved thinking signal: code that sends no thinking back leaves no entry, so the developer separately checks that requests hold `thinking` blocks.